`contact_center_recording:read` is a classic Zoom OAuth scope described as "View your contact center recording information." It has only two associated APIs, List queue recordings and List a user's recordings. Its admin counterpart, `contact_center_recording:read:admin`, is described as "View all contact center recording information" and has four: the same two, plus List recordings and List engagement recordings. Both Zoom Contact Center entries appear in `classic-scopes.md`, the OAuth reference of the Zoom plugin in the anthropics/knowledge-work-plugins repository.